The point at which the Claude API's server-side compaction triggers is stated as a number of input tokens, with 50,000 as the API's floor. That number is the `value` of a `trigger` whose `type` is `input_tokens`. The trigger sits in an edit within `context_management`, and the edit's type is `compact_20260112`. Because the feature is a beta, the request must also name it. In the `anthropic` Python SDK that is done with `betas=["compact-2026-01-12"]`.